# Case study: a clean batch run that hid a Claude Sonnet 5.6 failure

This hypothetical review follows a team moving a travel-planning agent from Claude Sonnet 5 to Claude Sonnet 5.6 on the Messages API.

**What happened.** The team replayed saved conversations as a batch on Claude Sonnet 5.6 and saw no errors. After release, multi-turn requests began to return a 400 error containing "bound to a different conversation".

**Cause.** The agent rewrote its system prompt on every turn to include the current itinerary. Claude Sonnet 5.6 applies a prefix check whenever a thinking block is sent back: the system prompt, the tools and each earlier message must match what they were. A mismatch produces that 400 error by default.

**Why the old model never complained.** Claude Sonnet 5 does not run the check, and neither do Claude Sonnet 4.6, Sonnet 4.5, Sonnet 4 or Haiku 4.5. A team leaving Claude Sonnet 5.5 or Haiku 5.5 could be surprised too, since those models might accept the same request.

**Why the test missed it.** A batch item that fails the check returns no error by default, and the API can drop its failing thinking blocks. The batch therefore could not be relied on to expose the edit.

**Actions.** The goal is an append-only history, meaning that turns are added and earlier content is left alone.

1. Search the code for every place that modifies earlier turns. Teams whose history is managed by a product such as the Claude Agent SDK might find nothing to change; this team managed its own.
2. Replace each edit. Instructions and tools can be changed without editing what came before.
3. Pin the tool list of any MCP server whose list can change.
4. Rerun the tests on Claude Sonnet 5.6, outside a batch.